**I skipped model pinning when I set up Claude Code on Google Cloud. That just gives me the cheaper default, right?**

It doesn't. On Google Cloud's Agent Platform (the Google managed Claude service), leaving the primary model unpinned means you're billed at the Claude Opus rate, and Claude Opus models cost more per token than Claude Sonnet models. With nothing pinned, Claude Code's primary model is `claude-opus-5-5`, while its default Claude Sonnet model handles background tasks. If you want a different primary model, run `/setup-vertex` to reopen the wizard and pin one that your project can invoke. Google Cloud bills all of this as Agent Platform usage.